**Q: Since Sonnet is the bigger name, I figured Claude Sonnet 4.5 is told a larger token budget than Claude Haiku 4.5. True?**

Both get the same number. With context awareness, which only these two models have, the Claude API injects a token budget equal to the context window available to the request. That is 200k tokens on Claude Sonnet 4.5 and on Claude Haiku 4.5, so the tag in the system prompt reads:

```xml
<budget:token_budget>200000</budget:token_budget>
```

Image tokens are included in these budgets along with text. The API adds the tag automatically, so you never send it. Keep in mind that Claude Sonnet 4.5 is retired on Anthropic-operated platforms, while partner-operated platforms follow their own retirement schedules.